**Once plan-payroll has staged my run, what does it suggest doing next? I'd rather not be buried in follow-up offers.**

The natural next step is `/pay-the-bills`, which handles the vendor side with the same cash picture on screen. The plan-payroll skill in Anthropic's Small Business plugin names two nearby options as well: `cash-flow-snapshot` ("cash forecast") for watching the position as the invoice reminders convert, and `/close-month` ("close the month") for when the period wraps. There is a limit on the suggestions. Claude is told to offer at most three, and to skip any offer the owner has already declined in the same session.